On Monday morning, an identity engineer at a retail group notices that some sign-in settings she configured under the company's Claude parent organization have vanished. She suspects that the link to one of their login systems was altered over the weekend.

Anthropic's Compliance API keeps a record of identity provider connection changes in `GET /v1/compliance/activities`. `org_idp_connection_created` appears when a connection is added to the parent organization, and `org_idp_connection_updated` appears when a connection's settings are changed. The third type could explain her symptom: `org_idp_connection_deleted` means a connection was removed from the parent organization along with the settings that referenced it.

```http
GET /v1/compliance/activities?activity_types[]=org_idp_connection_created&activity_types[]=org_idp_connection_updated&activity_types[]=org_idp_connection_deleted
```

A page can hold fewer than `limit` activities while `has_more` is `true`, so a short page does not mean she has seen everything.